Every client matter in the AI Governance plugin of Anthropic's claude-for-legal repository carries a dated record of events, described in its seed text as "Append-only event log. Most recent at top." The record begins with a single dated entry titled "Matter opened". That entry says the intake interview was completed, names the slug that identifies the matter, gives the status as active, and can add any starting context worth keeping that goes beyond matter.md. In the ai-governance-legal matter-workspace skill, this file is `history.md`.